Turning thinking on or off in the Claude app always starts with a click on the model name beside the send button, and the next step depends on the model. If it has no effort levels, use the switch labeled "Extended". If it does have effort levels, hover over "Effort" to reach the control. Models that always think show nothing to switch there; the rest show a toggle named "Thinking" or "Extended".